A latency lever is a change that can shorten the wait in a Claude API application, such as prompt caching or lower effort. Most levers will not earn a place on any given workload. Selection therefore follows the workload's shape, meaning where the wait occurs, and a short list with a reason for each entry is better than a complete one.